A garden supply shop owner wants suggestions for what each customer might buy next. He would like the AI model to weigh several options first instead of jumping straight to one answer.

Chain-of-thought reasoning is the practice for this. It gives Claude time and space to collect its thoughts before answering, which Anthropic says allows more thorough and well-reasoned responses to complex queries. Templates from the Anthropic Console prompt generator, announced May 20, 2024, make use of it. Asked for a prompt that recommends products from a customer's previous transactions, the generator implemented it this way:

```
In a <scratchpad>, brainstorm 3 different product recommendations you could make to this customer based on their transaction history. For each potential recommendation, provide a brief rationale explaining why you think it would be a good fit for this customer.
```

The `<scratchpad>` holds the brainstorming: 3 candidates, each with a brief rationale.